More aggressive searching or file reading during agentic work can be obtained by spelling out, in the prompt, the occasions on which a tool should be used and the reasons for using it. Anthropic gave this advice in April 2026 to people whose prompts or harnesses were tuned for Opus 4.6. The default had shifted toward fewer tool calls and more reasoning, a balance that Anthropic says often yields better results, in Claude Opus 4.7.